**Q: My project folder is writable under srt and contains a symlink pointing outside it. I'm guessing a command can't use that link to write out there. Am I right?**

You are. On Linux and macOS, Anthropic Sandbox Runtime (srt) judges a write by where it lands once symbolic links have been followed. A link that sits inside an allowed write path but leads out of it gives the command nothing, and the write is refused. The rule works in the other direction as well: a link that leads into an allowed write path behaves like any other name for that place, so writing through it is treated the same as writing to the allowed location directly. What counts is the destination, not where the link lives.